Reasoning stays hidden on Claude Sonnet 5.6 unless a request asks to see it, and the same goes for the progress updates that the model writes between one tool call and the next. The cause is the default shape of a Messages API `thinking` block: a signature, with the text left empty. A developer who wants words in those blocks adds `display` to the thinking configuration (Ruby uses `display_`; C# and Go use `Display`) and gives it `"updates"` or `"summarized"`. Choosing `"updates"` also means sending the beta header `thinking-display-updates-2026-08-18`.

```json
"thinking": { "type": "adaptive", "display": "summarized" }
```